Quick lookups make up most of a genealogy assistant's turns, but untangling a contradictory family line deserves more care. Its developer tried turning the model up for just those turns and received a 400 error. Setting `max` for the whole session failed the same way.

The cause is `thinking: {"type": "between_tools"}`, the Claude API setting that runs Claude Sonnet 5.5 without up-front thinking. It has two limits involving effort, the control for how much the model thinks. A request combining it with `xhigh` or `max` returns a 400 error. So does a per-message `output_config.effort` that differs from the level currently in effect.

The developer can keep `between_tools` with one fixed level at `high` or below. To vary effort turn by turn, he needs adaptive thinking instead. Per-message effort is in beta, and each change holds for later turns until another replaces it.